# Decision guide: choosing an MCP server primitive by who controls it

A developer building a Model Context Protocol (MCP) server has to decide how to expose each capability. The MCP specification, version 2026-07-28, defines three server primitives, meaning the basic building blocks that a server offers: Prompts, Resources, and Tools. The specification arranges them in a control hierarchy, so asking who controls a capability points to the primitive that fits.

**Should a person choose when it is invoked?** Use a Prompt. Prompts are the user-controlled primitive, and MCP describes them as interactive templates invoked by user choice.

**Is it contextual data that the client should attach and manage?** Use a Resource. Resources are the application-controlled primitive. The client attaches this data and the client manages it.

**Should the language model use it to take an action?** Use a Tool. Tools are the model-controlled primitive, made of functions exposed to the LLM (large language model) so that it can act.

| If control belongs to | The primitive is | It consists of |
| - | - | - |
| The user | Prompts | Interactive templates that the user chooses to invoke |
| The application | Resources | Contextual data that the client attaches and manages |
| The model | Tools | Functions exposed to the LLM for taking actions |

Two of these are easy to mix up because both involve something being invoked. A Prompt is invoked because the user picked it, while a Tool is a function placed under the model's control. A Resource differs from both in that it is data and the application controls it.